One busy integration can affect every other app on the same Zoom account, because they draw on shared rate limits. The Zoom REST API applies those limits to the account as a whole rather than to each app separately. To keep watch on this, the Zoom plugin's `build-zoom-rest-api-app` skill in anthropics/knowledge-work-plugins recommends proactive monitoring of the `X-RateLimit-Remaining` headers.